Claude Fable 5.2 is the only model in the current Claude lineup whose `effort` parameter defaults to `high` on the Claude API. Claude Opus 5.6, Claude Sonnet 5.6, and Claude Haiku 5.5 default to `medium`. Adaptive thinking, in which the model decides how much to think, is always on for Claude Fable 5.2, Claude Opus 5.6, and Claude Sonnet 5.6. Claude Haiku 5.5 is listed as adaptive without "always on", as is the legacy Claude Sonnet 5.